Priya maintains a logistics company's build scripts and runs Claude Code, Anthropic's terminal coding tool, with telemetry switched off. After updating, she notices that auto mode asks about or refuses some tool calls, and she wants to know what changed.

Claude Code 2.1.319 changed how auto mode works when telemetry or feature flags are off, including behind LLM gateways. Auto mode can check a call on the server or with a classifier built into Claude Code. In these setups, a call the server can't check is now asked about or denied, and Claude Code does not fall back to the built-in classifier.

To keep using the built-in classifier, Priya sets:

```
CLAUDE_CODE_AUTO_MODE_SERVER=0
```

Her colleagues who reach Claude through Bedrock, Vertex or Foundry see no difference, since those providers were unchanged.